**New to this. The Android Video SDK skill in the Zoom Claude plugin links a pile of files. What order should I read them in?**

Follow the numbered "Start Here" list in `zoom-video-sdk-android`, the skill from the partner-built Zoom plugin in Anthropic's `knowledge-work-plugins` repository. It has nine entries.

Begin with `android.md`. Two concept files come next, `concepts/lifecycle-workflow.md` and then `concepts/architecture.md`. Fourth is the example `examples/session-join-pattern.md`, and fifth is `scenarios/high-level-scenarios.md`.

Entries six to eight are references, in this order: `references/android-reference-map.md`, `references/environment-variables.md`, and `references/versioning-and-compatibility.md`. The list closes with `troubleshooting/common-issues.md`, so troubleshooting is the last stop after the concepts, example, scenarios, and references.